Port 8787 carries the runtime and port 5173 the web app once `npm run dev` is running, a step that follows `npm install` and a one-time `ant apply agents environments`. For production, the frontend goes to `web/dist` through `npm run build`, and `npm start` then serves API and built frontend from a single port. Type checking of both workspaces is done by `npm run typecheck`. This is the manual command set of the Claude Managed Agents × CopilotKit finance assistant quickstart in anthropics/claude-quickstarts.